**Dream status `running` (Claude Dreams API, beta)**

`running` means that a dream is reading its inputs and writing its result. In the Claude API's Dreams API, which is in beta, a dream is an asynchronous job whose inputs are one memory store and a set of past sessions, and whose result is a reorganized version of that memory store. The token counts in the dream's `usage` object update for as long as this status lasts. The `outputs` array can still be empty for a short time after the dream starts running.